**During an uplift, how does the Code Modernization pane know which modules changed? I assumed it ran a diff tool or a build.**

No program is run inside either tree. For an uplift, one of the Code Modernization plugin's modernization tracks, the early-access live progress pane compares the working copy with the legacy tree by file name and size, using the file API alone.

That method has a known blind spot. An edit that leaves a file exactly the same size is not seen by the comparison. The change can still surface in two other ways: a test run in that module shows it, and so does a write made during the session.